A developer who wants to see how a Claude Code plugin can pause a tool call and hand the decision to the user has a small, complete example on GitHub. It intercepts a risky shell command, keeps it from running for the moment, and reports what that command would change. The example is a mod, meaning a plugin with a hooks module, and its name is Blast Radius. It lives in the repository anthropics/claude-code-playground under `claude-code/mods/blast-radius`.